**Q: SearchAtlas Toolkit plugin: where does it connect, and does anything run at startup?**

The plugin includes one listed connector, named Searchatlas, which connects to `mcp.searchatlas.com`. The toolkit's SEO, Google Business Profile (GBP), PPC, content and AI visibility workflows are described on the Claude marketplace as powered by the SearchAtlas MCP (Model Context Protocol). As for startup, yes: the SearchAtlas Toolkit also includes a SessionStart hook, a piece of the plugin that runs when a session starts. Both come alongside the using-searchatlas skill and the plugin's slash commands.